# Change request review: deleting an upgraded project

**Request.** Delete a finished project in a Claude Enterprise organization through the Compliance API. It started as a classic project (a bundle of chats) and was upgraded to the new projects experience, where a project holds remote sessions. The requester has exported the session list.

**Decision.** Returned for revision, for these reasons.

1. *The export is too narrow.* It should also cover the project's attachments and the owner's chats. The plan should also state that the session export may be incomplete: the list can leave out some older sessions, and Delete project can remove them anyway.

2. *The plan expects the response to list affected chats.* It will not name them, and they can be in any project or none. Call List chats beforehand with the owner's ID in `user_ids[]` and without `project_ids[]`.

3. *The upgrade matters.* Chats of an upgraded classic project can continue in sessions in the cloud, and upgrading moves most of the owner's sessions in it to the new project. Delete project can delete some of those sessions. Such a chat stays and Get chat messages keeps returning its messages, yet it can stop accepting new ones and lose content held only by its session. Removing the chat itself takes Delete chat.

4. *Cowork chats are unaccounted for.* A chat that the owner opened from a Cowork session can stop taking messages if the delete removes that session, and the plan must not assume it will remain.

5. *A smaller change may be enough.* If the goal is one obsolete attachment, export it if it must be kept and pass its current ID to Delete file. The API then stops returning it and the stored content is erased, though some content can be left. Both deletes are permanent.